**Three needs that Resumable Messages meets**

Resumable Messages fits three situations on the Claude API, where the feature is in beta. The first is volume: a turn must produce more output than one request allows. The second is duration: a turn must run longer than one request allows. The third is truncation: long responses end partway through a sentence or a tool call. In each case the feature lets the turn pause and complete in a later request through a resumption token.